Capping thinking at a chosen token count works on Claude Haiku 4.5 under any Claude API version, yet the same request fails with a 400 on Claude Haiku 5.5. It also fails on Opus 4.7, Opus 4.8, Fable 5, 5.1 and 5.2, Claude Opus 5, Claude Opus 5.5, Claude Opus 5.6 and Claude Sonnet 5.6. The cap is written as `thinking: {type: "enabled", budget_tokens: N}`. For the Opus, Fable and Sonnet models listed here, that form has been removed, and requests should carry `thinking: {type: "adaptive"}` instead.